Condition-defined classes are ticket categories described by conditions instead of by example tickets. They suit Claude better than traditional machine learning (ML) because Claude excels at applying the underlying rules. Traditional ML approaches often depend on bag-of-words models or simple pattern matching. Classification rules based on semantic understanding, the meaning of the text, are thus an indicator for choosing Claude.